**Q: I put `'timeout' => 5.0` in `requestOptions` for the Claude API PHP SDK, yet slow calls run well past five seconds. Is this a bug in my code?**

Your option is in a valid place, but the PHP SDK doesn't enforce `'timeout'`, so by itself it does nothing. The limit that works belongs on the HTTP client that sends the requests. Create a Guzzle client with its own timeout, in seconds, and pass it as the `'transporter'` request option:

```php
use Anthropic\Client;
use GuzzleHttp\Client as GuzzleClient;

$client = new Client(requestOptions: [
    'transporter' => new GuzzleClient(['timeout' => 5.0]),  // seconds
    'maxRetries' => 2,  // the default
]);
```

Here `GuzzleClient` is an alias for `GuzzleHttp\Client`. The five seconds apply to an attempt, and timed-out attempts are retried, so the whole call can still last longer.